**Q: Is `us-east-2` mandatory for an EFS workspace? I figured I'd pick whatever now and move it later.**

It's recommended, not mandatory, but moving later isn't possible. A workspace's **AWS region** is fixed once you set it. Anthropic suggests `us-east-2` for an Enterprise Frontier Safeguards (EFS) workspace on Claude Platform on AWS because it avoids network transfer costs.

You get to make this choice because EFS, which is in beta, should go on a newly created workspace, even if your organization has others already. Don't confuse this setting with the region of your Amazon S3 bucket, where Anthropic's recommendation is `us-east-1`.